**Planning a load test on `claude-opus-4-8`. Its group isn't in our test workspace's rate limits response, so nothing will throttle us there, correct?**

Incorrect: absence from that response doesn't mean unlimited. By default, the Rate Limits API endpoint `/v1/organizations/workspaces/{workspace_id}/rate_limits` lists only overrides, the values set on the workspace itself. A rate limit group missing from `data` has no override at all, so the workspace inherits the organization-level limits for that group.

To see what it inherits, look the model up on the organization endpoint with Admin API credentials (Python SDK):

```python
import anthropic

client = anthropic.Anthropic()

for entry in client.organization.rate_limits.list(model="claude-opus-4-8"):
    for limit in entry.limits:
        print(f"{limit.type}: {limit.value}")
```

Adding `include_inherited=true` to the workspace request also brings inherited values into view.